Forty bakeries, forty Slack channels, and a loop that pushes the same Claude configuration into each one. The chain's developer reruns it whenever head office changes its mind.

A single workspace-level change replaces that loop. The Claude Tag API, in beta for Claude Enterprise organizations, edits the settings that govern Claude in Slack. In Python, the developer takes the workspace's `slws_` ID from List Slack Workspaces and passes it, with a `settings` dictionary, to `client.beta.organization.claude_tag.slack_workspaces.update`. The value then applies in every channel that doesn't set its own.

Channels that the old loop wrote to keep their own values, so they follow the workspace only after those values are cleared with `null`. Clearing a stored `false` can turn Claude on.

Instructions work differently: a channel's own instructions are added to the workspace's. Changing a workspace's guest policy can also end Claude's running sessions in the channels that inherit it.